What would break or slow down first if a team lost access to Claude tomorrow? What is the most valuable thing a person has done with Claude recently? Both questions aim at the value Claude provides, and both are examples of the default questions in Claude Enterprise in-app surveys, the feature that shows members a short card at a natural break in their work.